Confirming that a signature image landed in the right spot on a PDF is done visually in Anthropic's PDF Viewer plugin. Once the image annotation is placed, Claude is directed to capture the signed page using `get_screenshot` and let the user see it. A misplaced signature is then moved through `update_annotations`. This check-and-adjust routine is the "Verify" step, fifth in the workflow of the `/pdf-viewer:sign` command.